Testing the backup is an optional step in upgrading self-hosted Claude Managed Agents, and it confirms that the encrypted database dump loads. An error-free backup isn't optional. If the `pg_dump` and `age` commands that make the backup show any error, on Kubernetes or on Docker Compose, the backup isn't usable. Fix whatever caused the error and make the backup again before continuing to the new release.